**How to write a segment prompt for a casual UGC video with QuickDesign**

These steps follow the QuickDesign skill in the anthropics/claude-plugins-community repository. They apply to documentary or casual UGC (user-generated content) videos built from several segments in Seedance R2V, the reference-to-video capability that the QuickDesign CLI lists under Seedance 2.0.

1. **Open with the first frame, written as a still composition.** Suitable phrasings include "Wide shot, full body in frame, environment dominant", "Over-the-shoulder, with the laptop screen visible in foreground" and "Vertical 9:16 selfie POV — face fills the upper two-thirds of the frame".
2. **Repeat that framing in every segment.** Cardinal rule #10 of the skill's SKILL.md bars changes of camera angle or distance between segments unless the user explicitly asks, because a kitchen demo, street interview or founder POV reads as one camera point.

```
Seg 1 first frame: "Medium shot framing chest-up, eye-level"
Seg 2 first frame: "Medium shot framing chest-up, eye-level"  (same as Seg 1)
Seg 3 first frame: "Medium shot framing chest-up, eye-level"  (same as Seg 1)
```

3. **Add the identity anchor**, written `@Image1`.
4. **Describe the scene or setting.** If location continuity matters, include the pin "in the same exact setting".
5. **Write the action line**, which states what the subject does.
6. **Add the quoted speech.**
7. **Finish with lighting and format.**
8. **Check that no camera-motion verbs remain.**

No step asks for incidental movement. The skill's reference file `first-frame-not-camera-motion.md` says that Seedance R2V adds breathing, slight head turns, hand gestures and ambient parallax by itself, so the writer picks the starting frame for each segment and lets Seedance handle the rest.